**Design note: automating the spec pass**

*Scope.* This note covers how the requirements and design play in Claude Academy's AI-native SDLC playbook moves from a manual Claude session to an automated job. The pass takes intent.md (the approved request) and produces spec.md (the requirements and design spec).

*The unit being automated.* In its manual form, the product owner opens a session with the organization's skills available, attaches intent.md and sends a prompt. That prompt does three things: it points at the intent, names the constraints and demands flagged concerns. The playbook's example prompt ends with this instruction: "Describe clearly any areas of concern, especially where you cannot satisfy contradicting policies."

*Stages.* The prompt is run by hand at first. It is then codified as an organization-level slash command. Finally, acceptance of intent.md in the intent home becomes the trigger: a non-interactive job fires on the merge, runs the pass with the organization's skills loaded, and commits spec.md as a pull request. The CI/CD play in Stage 5: Deploy covers the plumbing. After this last stage, the product owner's first involvement is the review.

*Governance.* The skills constrain the spec during writing, which applies live policy immediately rather than leaving conflicts for a review weeks afterward. Three things are logged in version control: the spec, the prompt behind it and the skill versions in force. Sign-off belongs to the product owner, who also sends flagged concerns to the named policy owners.

*Measurement.* The play's leading indicator needs two Git timestamps, the intent.md commit and the spec.md commit for the same change. The elapsed time between them is compared with the old requirements-plus-design cycle.